"Create on-brand content" is a use case on Claude Academy, filed under Marketing and built for Claude Cowork. It is listed at about 10 minutes. The workflow has Claude draft blog posts, landing page copy, emails and ad copy in a company's own brand voice, working from a folder that holds the campaign brief, the brand guidelines and a few strong past pieces.